Managed Agents resources and organization resources can share a Terraform configuration on the Claude API without sharing a credential. Every block of Anthropic's Terraform provider should hold just the access its resources require, so leave the workspace credential to the unaliased default block and move organization access to a second block. That second block gets an `alias`, points its `profile` argument at the organization-level profile, and isn't allowed to include `workspace_id`.